The `knowledge` component lets the Account Intelligence Agent in Anthropic's agent-sdk-workshop check the mock sales playbooks. Removing it is a suggested experiment in that breakout: without `knowledge`, the renewal-briefing agent can no longer consult the playbooks. Participants then watch whether it still spots the risk signal in account A-2201 (Pelledryn Data Sciences) or just reads the usage numbers back.